A human makes the final call on the pull request (PR) that Anthropic's example incident response agent opens. Custom tools provide both the ability to open the PR and the gate on that action. Placing a destructive action behind human approval in this way is a lesson of the Claude Managed Agents webinar on site reliability engineering (SRE), "Cooking with Claude: Building an SRE Incident Response Agent."